Pasting a YouTube, Vimeo, Loom, or Google Drive link onto a slide makes the deck play that video in Claude Desktop on third-party (3P) 20.3155.0 or later. Playback depends on network access: the device has to reach the video site's hosts, because the player is loaded straight from that site. No admin action turns the feature on, as videos on slides are enabled by default outside Claude for Government.